**Making, browsing and inspecting vaults in Managed Agents**

To set up a new store for Anthropic-managed credentials in the Claude Managed Agents beta, send `POST /v1/vaults`, the operation named CreateVault. Seeing which vaults exist takes a `GET` on that same path, known as ListVaults. Looking at one vault in detail means adding its ID, as in `GET /v1/vaults/{vault_id}`, which is GetVault. The Go SDK exposes these three as `client.Beta.Vaults.New`, `client.Beta.Vaults.List` and `client.Beta.Vaults.Get`.